At a logistics firm, all AI traffic already passes through one internal proxy, which forwards it to Amazon's cloud. The platform engineer adding Claude to Office assumes he should therefore choose the AWS option.

The `/claude-for-msft-365-install:setup` wizard asks about this first, calling it "the thing admins get wrong": do you already run an LLM gateway (LiteLLM, Portkey, Kong, etc.)? If the answer is yes, the correct path is `gateway`, even when the gateway routes to Vertex or Bedrock underneath. The Claude Office add-in talks to the gateway, not to Google or AWS, so the engineer only needs the gateway URL.

An admin with no gateway chooses `vertex` or `bedrock` according to where the organization's infrastructure lives. On those paths the add-in authenticates directly to the cloud provider.